A fifth-grade teacher new to the grade cannot tell whether a wrong answer reflects last year's material or this year's. The teacher guide produced by the `k12-check-for-understanding` skill, from Anthropic's `anthropics/k12-teacher-skills` repository, addresses this near the top in a callout headed "Progression & coherence context".

```html
<div class="progression-ctx">
  <strong>Progression &amp; coherence context</strong>
</div>
```

The callout is 2–3 sentences covering three points. It names the prerequisite understanding the check assumes. It says what makes the standard's demand distinctive at this grade. It then explains how that decides whether a response routes prior-grade, back to earlier content, or on-grade, to a part of the current standard. Reading it before the item tables gives him the reasoning behind the next steps those tables suggest.